Sandstone describes itself as "the home for AI-native legal departments," built by legal experts and general counsels (GCs). By the company's own account, the product connects every request, document, company and person tied to legal work into one system. Sandstone has a connector listed on the Claude marketplace, which brings this connected legal context into conversations with Claude.